**Laying out elements side by side in a Claude Code mod**

Placing a button next to a line of text, two columns apart, takes a flex container with `flexDirection: 'row'` and `columnGap: 2`. Gaps and `padding` can also be named steps, `'xs'` through `'xl'`, from Claude Code v2.1.299; older releases won't draw a tree that contains one. The container works on every surface and also takes `borderStyle`, `width`, and, from v2.1.326, `overflowX`. That element is `Box`. In the code, `addOne` is your own callback.

```javascript
Box({
  flexDirection: 'row',
  columnGap: 2,
  children: [
    Button({ key: 'more', label: 'Add one', onPress: addOne }),
    Text({ children: ['Count: 0'] }),
  ],
})
```